A meal-kit company adopts a new naming convention, and a developer renames the secret prefix in the agent server's settings file to match. Soon the server can't locate credentials that worked the day before.

A self-hosted Claude Managed Agents server with a `secret_store` section writes vault credential secrets to your secret manager and keeps only references in its database. Several changes make it lose sight of secrets written earlier:

- Removing the `secret_store` section.
- Changing `type`, `prefix`, `region`, `project` or `vault_url`.
- Changing `mount` or `namespace`, two optional HashiCorp Vault settings.
- Pointing `address` at a different Vault.

The server finds those secrets again only when the old values return, so the developer must put the previous prefix back. Decide these settings once, when you first configure the secret manager.